# Troubleshooting: clicking a link or path in Claude Code fullscreen rendering

Fullscreen rendering, a research-preview mode of the Claude Code CLI, captures mouse clicks, so links and file paths follow its rules. Check the symptoms below.

**A plain click on a URL or path opens nothing.** To open a URL or file path, add a modifier key. Hold `Cmd` on macOS, or `Ctrl` on Linux and Windows, while clicking. When Claude Code handles the click, a file path in tool output opens in your file manager with that file selected.

**`Ctrl`-clicking a file path on Linux or WSL has no effect.** Claude Code relies on a file manager that provides the `org.freedesktop.FileManager1` D-Bus interface. If none is present, nothing opens.

**A path like `\\server\share\file.ts` isn't a link.** This is intentional. Claude Code displays network (UNC) paths as plain text because opening one can send your Windows credentials to the host named in the path.

**The file appeared next to the conversation instead of in the file manager.** On macOS in Ghostty or Warp, holding `Cmd` and clicking a file path opens the file beside the conversation whenever Claude Code can show it there.

**Links behave differently inside VS Code.** In the VS Code integrated terminal and similar terminals built on xterm.js, Claude Code does not handle the click itself. It defers to the terminal's own link handler, which responds to the same modifier-and-click gesture.